**Overload and connection errors while async calls are running**

Overload and connection errors can end an async tool loop on the Claude Messages API once the SDK's own retries run out, and the sample Python loop then stops its running work. When that work has to last longer than the retries, catch these two kinds of error and send the request again while calls are running. Put a delay between attempts and a limit on them. Wrapping the SDK in a retry loop is usually advised against; this case is an exception because it keeps the running work alive.